Before approving a new tool, a solutions architect wants to know how its requests actually reach the company's Insider One data. He also wonders what happens to those controls if the tool gains more features later.

The Claude marketplace listing for the Insider One plugin makes a statement that covers every request sent through Insider MCP, its natural-language connection to Insider One CDP and APIs. All requests, it says, are "permission-based, transparent, and executed through predefined APIs." So a question typed in plain words is carried out through APIs defined in advance and is subject to permissions. The listing gives the purpose of this design as ensuring security, control and scalability as capabilities expand over time, which speaks to his second question. In his review notes he records these properties as claims made by the Insider One listing.